**Starting folder and folder picker in a WSL session**

A WSL session in Claude Code Desktop, meaning a Code tab session inside a WSL 2 distribution on Windows, begins in the distribution's home directory. The folder picker is then used to choose a project folder. It browses inside the distribution and shows Linux paths such as `/home/you/project`. The first session in a given distribution takes a little longer to start, because Claude sets itself up inside it.